A positive number means that uncommitted edits grew `CLAUDE.md` in Claude tokens, and a negative number means that they shrank it. The Python script producing that number reads the `HEAD` version through git and the working copy from disk:

```python
from anthropic import Anthropic
import subprocess

client = Anthropic()
def count(text: str) -> int:
    return client.messages.count_tokens(
        model="claude-opus-5-6",
        messages=[{"role": "user", "content": text}],
    ).input_tokens

before = subprocess.check_output(["git", "show", "HEAD:CLAUDE.md"], text=True)
after = open("CLAUDE.md").read()
print(count(after) - count(before))
```

The difference holds for `claude-opus-5-6`, so set the inference model ID there. Both counts come from separate `client.messages.count_tokens` calls in the Anthropic Python SDK.